Running scans by hand every few weeks feels slow to a platform engineer, who would like the work to start on its own when something relevant happens. According to Anthropic's guide "Using LLMs to secure source code" (May 27, 2026), which covers securing code with Claude Opus, some teams had gone as far as connecting their harnesses, the programs that run scanning agents, to events. It gives three examples. A bug bounty report triggers an automated variant analysis, a search for related instances of the same bug. A security review triggers scanning and gets candidate findings attached. A verified vulnerability updates the static analysis tooling so that it is prevented in the future.